**Q: Our project has settled on Hosted on Azure for Claude in Microsoft Foundry. Does that leave us only one or two models?**

It leaves you eight. Hosted on Azure means an Anthropic-operated service running on Azure infrastructure, and these models offer it, shown by default deployment name:

| Family | Models |
| --- | --- |
| Opus | `claude-opus-5-5`, `claude-opus-5`, `claude-opus-4-8` |
| Sonnet | `claude-sonnet-5-6`, `claude-sonnet-5-5`, `claude-sonnet-5` |
| Haiku | `claude-haiku-5-5`, `claude-haiku-4-5` |

Each of the eight is also available hosted on Anthropic, so you can later change hosting without changing models: create a new deployment with the other option and switch the name in `model`. The other Claude models in Foundry's lineup, including Claude Opus 5.6 (`claude-opus-5-6`), are hosted on Anthropic only.